The legal operations team at a shipping line calls its in-house add-on "the charter checker," and that name is all the developer has on her ticket. To make Claude load it in the team's Slack channel, she needs an identifier.

A Claude Tag Bundle, which gives Claude tools in Slack, refers to each plugin by an ID starting with `plugin_`. Because her own organization published this one, she lists plugins with the Plugins API, filters by `owner_type=organization`, and takes the plugin's `id`. Her Enterprise Admin API key needs `read:plugins` for the lookup.

She then includes the ID in the Bundle's full plugin list through the Claude Tag API, which is a beta for Claude Enterprise organizations. A valid ID doesn't guarantee success: the API refuses to add any plugin that doesn't meet the conditions for adding plugins, so her script should handle a refusal.